**Four tools with the `ZohoMCP_` prefix**

Four tools appear under the "Tools" heading of a Claude marketplace listing for controlling project data and task operations over MCP (Model Context Protocol). In the order given, they are `ZohoMCP_executeTool`, `ZohoMCP_getFeatures`, `ZohoMCP_getSchema` and `ZohoMCP_listTools`. Together they form the tool set shown for the Zoho Projects MCP connector, found at claude.com/marketplace/plugins/zohoprojects.